A formula derived under narrow assumptions can be carried into a broader setting without the author saying so. To catch this, a proof verifier follows each identity to the place it first appeared, lists the assumptions in force there, and tests whether they remain true where the identity is applied. The underlying question is whether the identity was established in general or for a special case that was quietly extended. The math-olympiad plugin (anthropics/claude-plugins-official) lists this check in its verifier_patterns.md file as Pattern 23, titled "Formula's scope never stated".